Some members of a Claude Enterprise organization are out of reach for Admin API updates and removals. They are the organization's owners, its single primary owner, and the people who manage membership, shown in reads as `owner`, `primary_owner` and `membership_admin`. A bulk role-change script should skip anyone with those values, because these administrative roles are handled in claude.ai organization settings.